Pull requests on Samuel's mobile team keep failing review over indentation in files that Claude wrote or changed. He has a formatting script and wants everyone who uses the team's Claude Code plugin to get it run after each change.

A plugin hook on the `PostToolUse` event does that. A hook is an action Claude Code runs automatically at a point in its lifecycle, and the `matcher` limits this one to `Write` and `Edit`. Samuel saves this as `hooks/hooks.json` at the plugin root:

```json
{
  "hooks": {
    "PostToolUse": [
      {
        "matcher": "Write|Edit",
        "hooks": [
          {
            "type": "command",
            "command": "\"${CLAUDE_PLUGIN_ROOT}/scripts/format.sh\""
          }
        ]
      }
    ]
  }
}
```

The script must be saved at `scripts/format.sh` in the plugin and made executable. The escaped double quotes keep the expanded path as one shell word. To test it, Samuel loads the plugin, asks Claude to edit a file, and checks whether the script reformatted it.